**Q: I'm writing a small HTTP wrapper by hand. Which headers does the call for unpausing a deployment take?**

The beta Unpause Deployment endpoint (`POST /v1/deployments/{deployment_id}/unpause`) in the Claude API lists three headers, and all three are marked optional:

- `anthropic-version`, a string
- `anthropic-beta`, an array of AnthropicBeta values
- `anthropic-workspace-id`, a string

Anthropic's curl examples for the Claude API, Claude Platform on AWS and Google Cloud (Anthropic managed) all set the first two this way:

```
anthropic-version: 2026-10-21
anthropic-beta: managed-agents-2026-04-01
```

Only the AWS example also sends `anthropic-workspace-id`. Authentication comes on top of these and depends on the platform. On the Claude API, the example uses `Authorization: Bearer $ANTHROPIC_API_KEY`.